An overnight refactoring job for a mobile app's backend lets Claude edit source files and merges whatever comes out. The developer treats "Successfully replaced text" as proof that all is well, until a morning deploy fails on a broken function.

That message comes from the application's own handler for the text editor tool (`str_replace_based_edit_tool`), the Claude API tool through which Claude views and modifies files. It reports that a replacement was written, and nothing in the replacement step runs the code. After Claude changes a file, the changes should be verified, either by running tests or by checking that the code still works as expected.

For this job, that means adding a step between the edit and the merge. The developer can run the backend's existing test suite there, and for Python files a syntax check with `ast.parse` is one available check.